An iOS 27 (beta) developer who wants Claude requests to use prompt caching has nothing to switch on when the app talks to Claude through Apple's `LanguageModelSession`. There is no flag to pass and no opt-in step, because the library in between handles caching by itself. That library is the Claude for Foundation Models Swift package, currently in beta. Its automatic behavior comes without controls: the app cannot adjust the cache TTL or the placement of cache breakpoints.